For a theatre company's stage-management bot, the lighting-cue tools are already published on an MCP (Model Context Protocol) server. The Java developer has started rewriting each one as a hand-made tool definition for Claude and forwarding the calls manually.

The MCP connector on the Claude API fits better, since it works from the server itself. In the Anthropic Java SDK it takes two builder calls on the same request: `.addMcpServer(...)` for the server, and `.addTool(...)` with a `BetaMcpToolset` that names the server through `mcpServerName(...)`. With arguments elided:

```java
.addMcpServer(...)
.addTool(BetaMcpToolset.builder().mcpServerName(...).build())
```

The two calls are used together. The connector is beta, so `BetaMcpToolset` and the request's `MessageCreateParams` come from `com.anthropic.models.beta.messages`, and the request is sent with `client.beta().messages()`.